**Can web_fetch follow links from all my tools except one?**

*My Managed Agents agent has six custom tools. I want the built-in web_fetch tool to ignore URLs returned by one of them. Do I have to list the other five?*

No. When you create the agent with `POST /v1/agents` on the Claude API (beta, header `managed-agents-2026-04-01`), use the `except` form inside web_fetch's `url_sources`. Results from every tool then supply fetchable URLs, apart from the tools you name:

```json
{
  "name": "web_fetch",
  "url_sources": {
    "client_tool_results": {
      "type": "except",
      "tools": [{"type": "tool_reference", "name": "read_comments"}]
    }
  }
}
```

This object goes in the `configs` array of `agent_toolset_20260401`. The list takes 1 to 128 entries, each with a different name. An empty list is rejected, so send `"all"` when no tool should be excluded.